# Decision Guide: Picking a Chunking Strategy for RAG

A RAG (Retrieval Augmented Generation) application built with Claude on Google Cloud's Vertex AI has to break its documents into chunks before it can retrieve them for prompts. The main families are size-based chunking (equal-length strings, for example by character count), structure-based chunking (splits at headers, paragraphs or sections) and semantic-based chunking (related sentences or sections grouped with NLP techniques). Sentence-based chunking, which groups a set number of sentences, is a middle ground. The right choice depends entirely on the use case.

| Your documents | Strategy | Reason |
|---|---|---|
| Consistent structure | Structure-based | Gives the cleanest results |
| Mixed document types | Sentence-based | Often works well |
| Code or technical content | Character-based | Most reliable |
| Unknown formats | Character-based | Safest bet |

**Should semantic chunking be the default?** For most applications, no. It is the most sophisticated method: it typically breaks text into sentences, measures their semantic similarity with NLP techniques, and assembles related sentences into coherent chunks. That process can yield the highest quality chunks, but it is computationally expensive and more complex to implement, and the simpler approaches usually work well enough.

**Is the first choice final?** Often it is not, because chunking tends to be iterative. Begin with a simple approach, run it against your actual documents and use cases, and refine it according to the results. The best strategy is whichever one works reliably for your particular data and requirements.